The details of trial monitoring have to be written down in one of two places. They cover who monitors, how frequently, at what level of detail, and the distribution of monitoring reports. One place is Section 10.1.7 of the protocol, which must carry all of them when no separate plan is used. The other is a standalone document, which the NIH/FDA protocol template in the clinical-trial-protocol skill (anthropics/healthcare on GitHub) calls a clinical monitoring plan, or CMP.